**Q: "12-month cap." Twelve months of what, exactly?**

It depends on the contract's wording, and Anthropic's claude-for-legal vendor-agreement-review skill lists five possible readings of this "cap base": fees paid in the 12 months preceding the claim, fees payable in the current 12-month period, fees over the last 12 months of usage, fees under the current order form, or total fees ever paid. The skill notes that these can differ by an order of magnitude. For that reason Claude is told to quote the cap base verbatim from the contract. When the language is ambiguous, it raises this flag, filling in the brackets:

> "Cap base is ambiguous — `[the quoted language]` — could mean [X] or [Y]. Confirm before signing."